**Which Zoom authorization approach fits which moment**

Whether the user is installing for the first time or coming back decides how a Zoom App should ask for authorization, according to the Zoom plugin, a partner-built plugin in Anthropic's `knowledge-work-plugins` GitHub repository. For the initial install from the Marketplace, a browser opens and redirects back; that approach is web redirect. For later authorizations, a popup appears within Zoom with no redirect at all; that approach is In-Client OAuth. The comparison appears in an example in the plugin's `zoom-apps-sdk` skill.